**Q: I'm new to this and a little nervous. If I rewind files from the Claude Code command line, how do I know it worked, and will Claude start doing more work afterwards?**

A successful rewind prints one confirmation and then exits without sending a prompt. Given this command, where the session ID and checkpoint UUID were captured from a Claude Agent SDK session with file checkpointing:

```bash
CLAUDE_CODE_ENABLE_SDK_FILE_CHECKPOINTING=true claude -p --resume <session-id> --rewind-files <checkpoint-uuid>
```

the output on success is:

```text
Files rewound to state at message <checkpoint-uuid>
```

The UUID in that line is the checkpoint you passed, the user message of the prompt that started the turn. Rewinding changes files on disk; it doesn't rewind the conversation history.